"Why did it edit that file?" A developer maintaining a code-migration agent is reading a long session history in search of the answer. Her script fetches everything and then discards most rows with an `if` statement, since she cares only about the tools the agent called and what they returned.

Claude Managed Agents, which is in beta, can do that narrowing in the request. When you list a session's past events, pass a `types` filter and only events of those types come back. In the Python SDK:

```python
events = client.beta.sessions.events.list(
    session.id,
    types=["agent.tool_use", "agent.tool_result"],
)
for event in events.data:
    print(f"[{event.type}] {event.processed_at}")
```

The values are event type strings, which follow a `{domain}.{action}` pattern. Leaving `types` out returns the session's full event history instead.